# Code review: parsing `x-claude-code-prev-tool-durations` in a Python gateway

Claude Code v2.1.273 or later can send gateway hint headers, per-request facts for scheduling, caching, or attribution. Their values are printable ASCII and never include prompt text or file contents. One hint, `x-claude-code-prev-tool-durations`, reports how long the tool calls took whose results the request carries, for example `Bash=742;Read=9`. It arrives on the same conversation's next request after a batch of tool calls, from the main session or a subagent.

Submitted code:

```python
def tool_stats(value):
    if value is None:
        return {"ran_tools": False}
    times = dict(p.split("=") for p in value.split(";"))
    return {"ran_tools": True, "gap_ms": sum(int(v) for v in times.values())}
```

**Missing header.** Compaction calls, side requests, and the first request of a new prompt never carry it. Absence does not show that a turn ran no tools, so `False` is wrong.

**Using a dict.** There is one entry per tool call that ran, in the order results were collected. A dict collapses repeated names.

**No decoding.** After splitting on `;` and then `=`, each name must be percent-decoded.

**`gap_ms`.** Each time, in whole milliseconds, leaves out permission prompts and hooks, and parallel calls each report their own duration. The sum is not the gap between requests. The list may also be incomplete, because Claude Code caps it at 32 entries and 4 KB and keeps the first ones.

Revised code:

```python
from urllib.parse import unquote

def tool_durations(value):
    if value is None:
        return None  # unknown
    entries = []
    for part in value.split(";"):
        name, ms = part.split("=")
        entries.append((unquote(name), int(ms)))
    return entries
```